# Letter to a new teammate: why we send file contents, not links

Welcome to the project. You asked why our client encodes every attachment before it reaches our self-hosted Claude Managed Agents server, when passing a link looks simpler. There are three reasons.

First, links depend on where model calls go. A self-hosted server can send them to the Claude API, to a cloud provider, or to its operator's own model gateway. A `url` source in a user message loads in just one of those arrangements: the Claude API with no model gateway in between. Anywhere else, the model receives the URL and not the image or document behind it. A `base64` source avoids that dependency, and a document can use a `text` source as well. The provider choice matters elsewhere too: with a model gateway, or Amazon Bedrock in AWS GovCloud, sessions should be created without async tools.

Second, our workers can't use links for images or documents at all. If a worker's tool result carries a `url` source, the server answers with a `400` error.

Third, a link that does load is outside our server's web and MCP settings. The Claude API can fetch it from any site, even when web tools are off, and the URL itself can carry data to that site. If you ever forward a message from an untrusted source, inspect its URLs before it enters a session.

A broader switch exists. In the Claude Console, an organization admin can turn off images and PDFs by URL, in the organization that our server's Developer API key belongs to. Every application in that organization is affected, so talk to their owners first.